**Three startup errors and what to check**

Setting up a new laptop, Oskar tries to run his team's chatbot and hits a different failure on each attempt, all before he can ask anything. The program is the TypeScript client from the Model Context Protocol (MCP) tutorial "Build an MCP client", and each message points to a specific check.

- `Error: Cannot find module`: look at the build folder and make sure TypeScript compilation succeeded. The client is built with `npm run build`.
- `spawn uv ENOENT` or `spawn node ENOENT`: make sure the named command, `uv` or `node`, is available. The client uses that command to start the MCP server.
- `Connection closed`: check the server path, and run the server command directly to see whether it starts.

For a launch line such as `node build/index.js node ./weather/build/index.js`, the direct test is `node ./weather/build/index.js`.